**Q: Why is the user's email missing on some `account_migration_failed` records?**

On that Compliance API activity type the email is filled in only when known. `migrated_user_email` and `migrated_user_id` (a tagged ID such as `user_...`) identify the user whose personal Claude account is migrating into the organization. On `account_migration_completed` and `account_migration_failed`, both fields are optional and nullable.

`account_migration_started` differs, because it always includes both fields. When a completed or failed record from `GET /v1/compliance/activities` lacks them, look up the started activity with the same `account_migration_id` and read the user from there. That lookup can come back empty for a failure, since a failed migration may have no recorded start activity.